**The `content` field of a Claude API message**

`content` holds what a message says, and on the Claude API it takes one of two forms. It can be a single string, which the API reads as text, or it can be a list of content blocks. Adding an image or a PDF calls for the list form with two blocks, one for the file and one for the text. This Python example pairs an image with a question:

```python
content = [
    {
        "type": "image",
        "source": {
            "type": "url",
            "url": "https://platform.claude.com/docs/images/vision-example.jpg",
        },
    },
    {"type": "text", "text": "How many birds are in this picture?"},
]
```